**Is the declined half of a fallback request free?**

*Budgeting question. With `fallbacks` set on `claude-fable-5-2`, I've been assuming that the declined attempt costs nothing and the whole call is priced as Fable. True?*

Neither assumption holds for a mid-stream decline. With the Claude API's beta server-side refusal fallbacks, where a declined request is re-run on a backup model in the same call, a decline that happens mid-stream is billed at normal rates. The rescue, meaning the backup model's run, is billed at that fallback model's own rates. If your fallback is `claude-opus-4-8`, the rescue uses `claude-opus-4-8` pricing. Cache repricing is applied automatically, so you don't arrange it yourself.

A decline before any output is a separate case, covered under "How refusals are billed" in the Claude Platform documentation on refusals and fallback.